A freelance web developer, Oskar, is adding an agent to a client's TypeScript project. He wants a function of his own to look at file writes before they happen, and he wants the compiler to confirm that its signature is right.

The TypeScript Claude Agent SDK (`@anthropic-ai/claude-agent-sdk`) provides the `HookCallback` type for hooks, which are callbacks that run on agent events. The signature is `async (input, toolUseID, { signal }) => {...}`, and registration happens under `options.hooks` in `query()`:

```typescript
import { query, HookCallback } from "@anthropic-ai/claude-agent-sdk";

const protectEnvFiles: HookCallback = async (input, toolUseID, { signal }) => {
  // his check goes here
  return {};
};

for await (const message of query({
  prompt: "Update the README",
  options: {
    hooks: {
      PreToolUse: [{ matcher: "Write|Edit", hooks: [protectEnvFiles] }]
    }
  }
})) {
  console.log(message);
}
```

`PreToolUse` fires before a tool call. The matcher limits Oskar's callback to the Write and Edit tools, so Bash commands bypass it.